**My manager isn't technical and wants to know what our team would notice day to day after moving from Amazon Bedrock to Claude Platform on AWS. What do I tell her?**

Three of the gains are easy to explain without code.

* **Document generation:** Agent Skills let Claude generate PowerPoint, Excel, Word and PDF documents.
* **Visibility:** The Claude Console shows quotas and usage analytics. You sign in to it through the AWS Console.
* **Support:** The team gets support directly from Anthropic, which operates Claude Platform on AWS. On Amazon Bedrock, AWS operates the stack.

AWS remains the invoicing party after the move, although billing goes through AWS Marketplace.